**Session settings that carried over to delegated work**

Two properties of a Claude Code session started passing down to delegated work on July 1, 2026, in version 2.1.198. The session's extended thinking configuration was inherited by subagents and by context compaction. The main session's model, with opus as the upper limit, replaced haiku as the model used by the built-in Explore agent.